**Q: Our MCP working group held a vote and too few people showed up for it to count. Is the proposal stuck forever?**

It moves to the next step, escalation. In a Model Context Protocol (MCP) working group, binding decisions go through lazy consensus, then a formal vote, then escalation. When the vote fails to resolve the matter, the group's Lead escalates it to Core Maintainers.

Three situations count as a failure to resolve: no quorum, no passage, or a contested result. Yours is the first, since quorum is 50% of active WG Members (the group's sustained contributors who hold that tier). The Lead carries out the escalation and is expected to give Core Maintainers clear context on the blocked decision.